A music teacher plays recordings to students while sharing his screen. The person building his lesson app wants two signals: one when the permission to share changes, and one when the sound of the share turns on or off.

The Zoom Video SDK for Web gives each its own event. `share-privilege-change` fires when the share privilege changes and passes `privilege`, typed as `SharePrivilege`. `share-audio-change` fires when share audio state changes and passes `state`, which is `'on'` or `'off'`.

```typescript
client.on('share-privilege-change', (payload: {
  privilege: SharePrivilege;
}) => {});

client.on('share-audio-change', (payload: {
  state: 'on' | 'off';
}) => {});
```

Both appear under screen share events in the events reference of the Zoom plugin, a partner-built Claude plugin kept in the anthropics/knowledge-work-plugins repository.